**Matching an error code about too many tools**

Priya maintains a scheduling assistant for a chain of dental clinics. While writing its error handling, she wants one branch for the case where a limit on available tools is exceeded, and she needs the exact string to compare against so that the branch doesn't miss it over a spelling difference.

The Claude Messages API defines an object for these error details, named `AvailableToolsLimitExceededErrorDetails`. It has one field, `error_code`, and that field has one fixed value:

```json
{
  "error_code": "available_tools_limit_exceeded"
}
```

Since the value is a constant, Priya can test for equality with `"available_tools_limit_exceeded"`, written in lowercase with underscores between the words. The field to read is `error_code`, and the object name to look for in the Messages API types is `AvailableToolsLimitExceededErrorDetails`.